Linked billing is a beta feature of the Claude API that lets the customers of a developer's product pay for the Claude usage in that product through their own Claude organization. Setup happens once per customer: the customer links their organization to the developer's app. From that point on, the payer is a per-request decision. For every Claude API request, the developer chooses whether the developer or the linked customer pays.